An engineering manager, Tomás, is scoping a sprint in which his team will connect Claude to Zoom's whiteboards. Before estimating, he asks how many separate actions the team has to account for.

The count is eight, according to the Whiteboard MCP tools reference in the Zoom plugin, a partner-built plugin in Anthropic's knowledge-work-plugins repository. The Zoom Whiteboard MCP server exposes these tools:

```
create_a_whiteboard_for_brainstorming
list_whiteboards
create_a_whiteboard
get_a_whiteboard
create_a_whiteboard_by_script
update_a_whiteboard_metadata
create_a_whiteboard_for_meeting_summary
create_a_whiteboard_for_strategy_analysis
```

Two of them read, namely `list_whiteboards` and `get_a_whiteboard`. Five create or generate a whiteboard, and `update_a_whiteboard_metadata` changes the metadata of one. Tomás can plan against these eight names, which the Zoom plugin records as the current `tools/list` result from `https://mcp-us.zoom.us/mcp/whiteboard/streamable`.